Sometimes a Claude Messages API response starts so quickly that the check of this request against the previous one is unfinished. The right move is to treat the turn as inconclusive, draw nothing from it in combination with `usage.cache_read_input_tokens`, and wait for the following turn. Cache diagnostics signals this pending state with a `diagnostics` object whose `cache_miss_reason` is `null`, which differs from the whole `diagnostics` field being `null`. In Python:

```python
pending = (
    response.diagnostics is not None
    and response.diagnostics.cache_miss_reason is None
)
```